**I've been looking at the Windsor.ai for Social Media plugin for Claude, and I assumed it only handles single-image posts on Instagram. Is that right?**

No, it handles more formats than that. The plugin's listing in the Claude marketplace names four kinds of Instagram post that it publishes: Reels, image posts, carousel posts and story posts. A carousel is a post with several items that viewers swipe through, and Reels are Instagram's short videos. Windsor.ai for Social Media is a plugin for publishing and managing organic (unpaid) social media from Claude through Windsor.ai, so by the listing's account, a single image is only one of four Instagram formats available to you.